# Design note: a session dashboard fed by Claude Managed Agents webhooks

**Goal:** Show the current state of each Claude Managed Agents session, a long-running interaction with an agent. Webhooks are in beta on the Claude API and Claude Platform on AWS (beta header `managed-agents-2026-04-01`).

**Decision:** A webhook triggers a refresh, and the displayed state comes from the API. Four delivery rules lead to this design.

1. **Retries are limited.** Anthropic tries each event at most three times per endpoint, with jittered exponential backoff between 5 and 120 seconds. Once the final attempt fails, the event is dropped. It isn't queued, and nothing signals the loss.
2. **Late subscriptions miss history.** Delivery goes to endpoints subscribed to the event's `data.type` when it is emitted. An event with no subscriber at that moment is never sent, even if a subscription is added later.
3. **Disabled periods leave gaps.** An endpoint that was auto-disabled for a redirect, a non-public IP address or sustained failures can be re-enabled in the Claude Console after a fix. Events from the disabled period aren't replayed.
4. **Order isn't guaranteed.** `session.status_idled` might arrive before `session.outcome_evaluation_ended` even when the outcome was produced first. A `.deleted` event can likewise precede `.archived` for the same resource.

**Consequences:**

- The handler fetches the session and stores what it finds. In the Python SDK the call is `client.beta.sessions.retrieve(event.data.id)`. For `session.deleted` there is no object left, so the event itself is final.
- Event types are subscribed before the features that depend on them launch.
- Because webhooks aren't a durable log, a reconciliation job lists or fetches resources through the API, including after an endpoint is re-enabled.